A bookkeeper serving several clients opens a session for a bakery, but the Google Drive connected is still signed in under another client's account. What is Claude supposed to do when the names don't line up?

The tenant-scope rules in Anthropic's Small Business plugin cover this case and a second one, where no business context exists yet. In either situation Claude is told to stop and ask in one line:

"The Drive connected here looks like <account>; is that yours, or should I use an upload?"

Here `<account>` stands for the connected account. Claude is told to read nothing until the answer comes. The reason is that nothing in the connector says whose Drive it is, so reading first could bring another company's files into the work. The bookkeeper can reply that the Drive is not the bakery's and upload the files instead.